Counting entries in a Rate Limits API response doesn't count Claude models. One entry can stand for several model versions that share the same limits, and some entries concern no model at all, because they cover the Message Batches API or the web search tool. What an entry actually represents is one rate limit group. A caller interested in only one kind of group restricts the list with the `group_type` query parameter.